In **Auto mode** on Claude Desktop 19.9903.1 or later, an approval that a hook gives for a tool call can have no effect, even though the same hook's deny and ask decisions keep working. What decides this is where the hook is declared. It happens when the hook sits in the header of a skill, slash command, or sub-agent, meaning under the `hooks` key in the file's frontmatter.